**Does the SDK scrub file paths from computer tool messages?**

No. When a desktop tool fails with a message naming a directory on your machine, that path stays in the text Claude reads, and so does any path in a tool's normal text output. The length limit on either is 4,096 characters. This holds for the beta computer toolset in the Claude Python and TypeScript SDKs. To control the wording, wrap the tool's work in exception handling and replace the original error with your own message, raised (or, in TypeScript, thrown) as a `ToolError`.